**Q: Our internal MCP server has no login. I set OAuth to "None" and left headers blank, yet the Claude add-in makes people click "Connect". Why?**

In Claude for Microsoft 365, "None" with no "Headers" is treated as OAuth sign-in. To connect with no sign-in, a managed MCP server needs "OAuth" set to "None" and at least one entry under "Headers" in the Enterprise Admin Console. The add-in then sends those headers and connects. A server that needs no sign-in still needs one entry, such as `X-Tenant-ID`. With "Auto-register (dynamic client registration)", or with "None" and no headers, each member selects "Connect" in the "Connectors" menu and signs in with OAuth. In that case, the authorization server must support dynamic client registration.